Archived agents are left out by default when the public beta Anthropic Terraform provider lists agents with `anthropic_beta_agents`. Once they are included, they can be told apart by the read-only `archived_at` attribute, which holds the time of archiving, or null for an agent that has not been archived. The switch that brings them in is the Boolean `include_archived`, whose default is false.

```hcl
data "anthropic_beta_agents" "with_archived" {
  include_archived = true
}

output "first_archived_at" {
  value = data.anthropic_beta_agents.with_archived.items[0].archived_at
}
```